Lucia, who oversees technology for a marketing agency, wants to hear from staff about what Claude is worth to them. She isn't sure which questions would draw out useful answers rather than vague approval.

In-app surveys in Claude Enterprise come with default questions that focus on value. They ask four things: the most valuable thing someone has done with Claude recently, how Claude changed the time that work took, which use of Claude a teammate should copy, and, if the team lost access tomorrow, what would break or slow down first. The surveys add the team's own perspective on its work with Claude. Lucia can start from these defaults, and as an admin she can also customize or remove questions.